Saved Outlook conversations, the writing style, and everything Claude has learned about a member's writing are permanently deleted when that member logs out of the Claude for Microsoft 365 add-in. Logging out is still required for anyone whose add-in is already connected and who wants to sign in to an Enterprise Admin Console organization from Excel, PowerPoint, Word, or Outlook. To do it, the member opens "More options", chooses "Logout", and confirms with "Sign out" when the add-in asks.